`iat`, `exp` and `tokenExp` are the time fields of the Zoom Meeting SDK signature in the Pattern 3 example of the partner-built Zoom plugin (anthropics/knowledge-work-plugins). The code sets `iat` to the current Unix time in seconds minus 30. It sets `exp` to `iat` plus 2 hours, written as `60 * 60 * 2`. In the payload, `tokenExp` receives the same value as `exp`.

```javascript
const iat = Math.floor(Date.now() / 1000) - 30;
const exp = iat + 60 * 60 * 2; // 2 hours
```